**Those tool listing blocks clutter my history. I figured I should strip them out before sending the next turn. Right?**

Leave them in. The MCP connector (beta) lets the Messages API call tools on remote Model Context Protocol servers, and with the `mcp-client-2026-09-15` or `mcp-client-2026-11-21` header, an `mcp_tool_listing` block records the tool list that a server returned.

Continuing the conversation takes two things. Send the assistant message back unchanged, listing block included, and keep using the same beta header on the next request. The API then works from the recorded list and doesn't query the server for its tools again. That matters because a server can change its tools at any time, and the recorded list keeps such a change from reaching Claude partway through.